A wet-lab technician needs an answer from a large public database but has never learned how to query it in code. She also needs to show her supervisor where the answer came from.

Claude Science, Anthropic's research app, ships a library of pre-built Python skills for this. If they are enabled, the skills allow Claude to access certain major open scientific databases. The technician asks her question in plain language. Claude then writes and executes the query against the source of record and returns the results with provenance, meaning a record of their origin that she can show her supervisor. The skills only give Claude this access when enabled. Information about network domains, connectors, and skills can be found in the Settings of Claude Science.